Opportunity writes by the `crm-autopilot` skill in Anthropic's small-business plugin happen only in its cleanup path and only on approval. Two Salesforce fields qualify: `NextStep`, proposed from the extracted next step, and `CloseDate`, proposed when the evidence names a date. `StageName` and `Amount` are never written; the skill flags them and defers, noting that stage drives the forecast the owner reports to other people. It also never creates an Opportunity unprompted and never closes one.